**Q: Our run logs show a sandbox dying at roughly the 60-minute mark while Claude was still working. Is that a crash or a timeout we misconfigured? This is self-hosted Claude Managed Agents on Kubernetes.**

It's neither. On Kubernetes and on Docker Compose, self-hosted Claude Managed Agents stops every sandbox after about 1 hour, whether or not a turn is still running. The limit is fixed, and no setting raises it, lowers it, or turns it off, so your configuration didn't cause it.

The stop doesn't end the turn. Work continues in a new sandbox, but only some of the agent's state comes along. For example, files in `/workspace` are kept and files in `/tmp` are lost. Plan long turns with that switch in mind.